`brainstorm-linkedin` is a skill in TechWolf's Content Studio plugin that generates LinkedIn post ideas from external sources, which its Claude plugin marketplace description lists as files, URLs and research. It applies when the user provides material such as PDFs, URLs or articles to brainstorm topics. The description also sets a limit: the skill is not for writing or developing drafts.